Some failed sends to a Claude Managed Agents session deserve another attempt, and others never succeed, for example once the session has been archived. The TypeScript reference custom tool loop for this beta API waits 10 seconds and tries again on 408, 409, 429, any 5xx, or an error with no status, which it reads as 500. It throws on 401 and 403, and it logs and discards the event for the remaining statuses under 500. These rules apply to the `Anthropic.APIError` raised by this call, where `signal` is an `AbortSignal`:

```typescript
await sessions.events.send(session.id, { events: [event] }, { signal });
```